**Q: I'm building my first Claude Code mod and I'd love for its pane to take over the whole terminal, and to respond to typing straight away. Is that possible?**

It became possible in Claude Code 2.1.334, which added two options for mods. The first, `placement: "full"`, lets a mod's pane fill the terminal in fullscreen mode, and it stays that way until the user presses Esc. The second is `autoFocus` on `Client`, which lets the pane's `Client` take keys from the start. Used together, they give you a pane that covers the terminal and receives keystrokes as soon as it appears. Filling the terminal is tied to fullscreen mode, so test your mod there.